**We've had a managed connector live in Claude Desktop on 3P for months. If I now make it off by default, does that only affect new staff?**

No, existing users are affected too. Adding `"defaultState": "off"` to a `managedMcpServers` entry that is already in use turns the connector off for all users who have not switched it on themselves. Scheduled tasks are included, so a user's scheduled task that relies on the connector loses it as well. People who switched it on themselves are outside that group, and anyone can turn it on, since `defaultState` sets the starting state without restricting access.

One exception applies: `defaultState` has no effect on a plugin's server that matches the entry.